Amazon Bedrock is a special case for Claude Opus 5.6 under Enterprise Frontier Safeguards (EFS), the beta Zero Data Retention (ZDR) offering that normally writes encrypted prompts, responses, and model reasoning to a bucket you own. On Bedrock, EFS might not write this model's data to your bucket. Eligible customers there can also qualify for ZDR on Claude Opus 5.6 with no bucket at all.